After a holiday campaign, a toy retailer's lead engineer has a short to-do list: retire the space used for the seasonal gift finder, fix a typo in another space's name, add one for a spring project, and copy its identifier into a deploy config.

All four jobs happen on one page. For Claude Models on Google Cloud (Anthropic managed), the Claude Console page **Settings > Workspaces** is where you create workspaces, rename or archive them, and look up workspace IDs, which start with `wrkspc_`. The exception is the Default Workspace created during setup, which can't be renamed or archived.

To get there, the engineer clicks **Open Claude Console** on the Claude page in the Google Cloud console, since email sign-in isn't available for this organization. Among the three predefined IAM roles, only `roles/claude.admin` on the project lets someone open the Claude Console.